**Q: My agent's sessions run for hours, and partway through I need to give Claude new instructions. Can I do that without throwing away my prompt cache?**

On Claude Opus 4.8, use mid-conversation system messages. The Messages API accepts an entry with `role: "system"` inside the `messages` array, placed after a user turn. This feature, launched May 28, 2026, preserves prompt cache hits when instructions change during a long-running session.

You don't need a beta header to send these messages. Their position is restricted, though: they are subject to placement rules, so check those rules before deciding where in the `messages` array your application inserts the system message.